If a colleague operates the self-hosted Claude Managed Agents server that you plan to call, you need two answers from them first: where the server is, and how you should authenticate to it. Some operators use single sign-on, in which case developers log in from a terminal. With no server yet, bring one up through the quickstart stack or a Kubernetes deployment. Install the newest `ant` CLI in either case. A running server, access to it, and that CLI make up the prerequisites for using the API.